**Learning that a Zoom share was cut off or its rules changed**

Two things can affect a user's screen sharing from outside in the Zoom Video SDK for Web. The host may alter the share settings, in which case the app receives `{ privilege }` through the `share-privilege-change` event. The local user may also be made to stop sharing, and then a `PassiveStopShareReason` enum value arrives as the whole payload of the `passively-stop-share` event. Both are among the events tabulated by the Zoom plugin in the anthropics/knowledge-work-plugins repository.

```javascript
client.on('passively-stop-share', (payload) => {
  console.log('Forced to stop sharing. Reason:', payload);
});
```